The `interleaved-thinking-2025-05-14` beta, which enables thinking between tool calls for extended thinking, is accepted on any model by the Claude API, Amazon Bedrock (`bedrock-mantle`), Claude Platform on AWS, Claude Models on Google Cloud (Anthropic managed), and Claude Models on Google Cloud (Google managed). These platforms ignore it where it has no effect. On Amazon Bedrock (`bedrock-runtime`), the beta goes in the `anthropic_beta` array of the request body, as in this JSON fragment:

```json
"anthropic_beta": ["interleaved-thinking-2025-05-14"]
```